A designer is finishing his last week at an agency that uses Claude's Team plan. He wants to take a record of his work and assumes one download will hold his chats, his uploaded briefs and the artifacts he built.

A member's Claude data export covers part of that. On Team and Enterprise plans, once an owner turns on "Allow members to export their own data", the export includes the member's own chats and links to the artifacts they own. It doesn't include the contents of files the member uploaded, so the briefs won't be in it. The artifacts come as links, and after leaving the organization he may not be able to open them. To keep a copy of one, he can open it and export or download it, if that option is available.